**Q: I've used MCP-UI, where I return the UI inside my tool result. MCP Apps standardized that same pattern, right?**

No. SEP-1865, the Final-status MCP Apps proposal created on 2025-11-21, calls that pattern embedded resources: the approach MCP-UI used at the time, where UI resources travel inside tool results. The authors acknowledged that it is more convenient for people building servers, yet they deferred it for two reasons: gaps in performance optimization, and difficulties in the process of reviewing UI. The design they accepted has servers predeclare UI as `ui://` resources, which tools reference through metadata. Since the SEP is a historical record of that design, consult the current specification for later changes.